A developer who wants Claude to answer questions from computed results, such as a square root, the distance between Earth and Mars, or the largest countries by population, can connect it to the Wolfram Alpha LLM API through tool use. Claude writes a query, Wolfram Alpha computes a response, and Claude builds its reply from that response. A worked Python example of this arrangement appears in the Claude Cookbook under the title "Using the Wolfram Alpha LLM API as a tool with Claude", dated April 3, 2024.